At a manufacturing firm, the source code lives on GitHub Enterprise Server. Farah, an Owner of the firm's Claude organization, is enabling Claude's pull request reviews and has reached a screen asking her to connect an account.

This is the GitHub connection step of Code Review setup, which comes after turning on the switch under **Review** in **Organization settings > Claude Ship**. When the **Connect GitHub** dialog opens, the admin clicks **Connect**. Because Farah's organization uses GitHub Enterprise Server, she selects her instance in the dialog first. GitHub asks her to authorize Claude, then returns her to the admin page with the **Add a repository** dialog open.

Some admins never see the **Connect GitHub** dialog. If **Add a repository** opens straight away, the GitHub account is already connected and there is nothing to authorize at this step.